**Q: I need the SIP address with passcode for a Zoom webinar. That's just a Get call, so `webinar:read` should do it, shouldn't it?**

A: No, that API has its own scopes. The classic OAuth scopes reference in the partner-built Zoom plugin (Anthropic's knowledge-work-plugins repository) associates Get a webinar SIP URI with passcode with two scopes:

```
webinar:write:sip_dialing
webinar:write:admin:sip_dialing
```

Both carry the description "Get CRC dial string with passcode", and each has this single associated API. Although it is a Get operation, the scope names contain `write`, and the API does not appear among the 19 APIs listed for `webinar:read`.